The response looks right, yet nothing on the screen moves. A developer at a sign-engraving shop asked Claude to open a job in the shop's layout software and got this block back:

```json
{
  "type": "tool_use",
  "id": "toolu_01WkoTUvSHDzTBu2xnGk8Ep8",
  "name": "left_click",
  "toolset_name": "computer",
  "input": { "coordinate": [512, 742] }
}
```

Requests from Claude's computer use tool (`computer_toolset_20260801`) are abstract, in the manner of "move mouse" or "take screenshot". The block describes a click but doesn't perform one. The missing part of his sandbox is the tool implementations: integration code that translates each request into an actual operation in the virtual environment.

His code should dispatch on the member `name` together with `toolset_name`, perform the action using the block's `input`, and report back in a `tool_result`. The Python and TypeScript SDKs also have a computer toolset class, in beta, as a starting point.